**Check your organization's policy before detaching an S3 bucket**

Look at the organization's policy ahead of any Admin API detach under Enterprise Frontier Safeguards (EFS, in beta). If it makes customer-owned storage mandatory, or demands that Anthropic Human Review stay off, it needs to be edited first. Otherwise, for a workspace that keeps Sealed Safety Data, Anthropic rejects the update that moves `inference_data_privacy.safeguards_storage` to `internal` and `inference_data_privacy.human_review` to `enabled`. The refusal carries the code `workspace_policy_violation`.